### A failed `policyHelper` blocks startup

When `policyHelper`, the executable that computes Claude Code's managed settings, fails on its startup run, Claude Code prints the reason and refuses to start. The refusal applies to interactive sessions, `claude -p`, Agent SDK sessions, background sessions, and most subcommands. This is deliberate behavior. A helper that has to keep working through an outage should serve settings from its own cache and exit `0`.